**Archiving a federation issuer from Rust**

Federation issuers can be archived through the Anthropic Rust SDK, whereas a method for deleting them is absent. Archiving posts to `/v1/organizations/federation_issuers/{federation_issuer_id}/archive` and hands back a `FederationIssuer`. That type is also the result of creating an issuer (`POST /v1/organizations/federation_issuers`, `IssuerCreateParams`), reading one with `GET` (`IssuerRetrieveParams`) and updating one (`POST /v1/organizations/federation_issuers/{federation_issuer_id}`, `IssuerUpdateParams`). Listing with `IssuerListParams` gives `Page<FederationIssuer>`. The accessor to call is `client.organization().federation().issuers()`.

```rust
// params: IssuerArchiveParams
client.organization().federation().issuers().archive(params).await // FederationIssuer
```